For a team that sources and screens deals, works through due diligence checklists, writes investment committee (IC) memos, and watches key performance indicators (KPIs) at portfolio companies, Cowork in the Claude Desktop app has a matching add-on. It comes from the financial services plugin set, which also works in Claude Code, and it builds on the financial analysis core plugin that is installed first. This add-on is called the private equity plugin. Review by a qualified professional should precede any decision based on AI-generated analysis.